Claude Sonnet 5.5 rejects `thinking: {"type": "disabled"}` in the Claude Messages API, but it can still run without up-front thinking and return progress updates that contain text. The setting that does this is:

```json
{
  "thinking": {"type": "between_tools"}
}
```

Three limits apply. No other field may sit beside `type`. The request works at `low`, `medium` and `high` effort and fails with a 400 error at `xhigh` or `max`. No model apart from Claude Sonnet 5.5 accepts `"between_tools"`; all the rest answer with a 400 error.